A participant joining is event 3 in Zoom RTMS (`PARTICIPANT_JOIN`), and one leaving is event 4 (`PARTICIPANT_LEAVE`). A camera turning on is 8 (`PARTICIPANT_VIDEO_ON`) and turning off is 9 (`PARTICIPANT_VIDEO_OFF`). Screen sharing starts with 5 (`SHARING_START`) and stops with 6 (`SHARING_STOP`). The first packet received is 1 (`FIRST_PACKET_TIMESTAMP`), a changed active speaker is 2 (`ACTIVE_SPEAKER_CHANGE`), an interrupted connection is 7 (`MEDIA_CONNECTION_INTERRUPTED`), and the default is 0 (`UNDEFINED`). Together these make up the `RTMS_EVENT_TYPE` enum documented in the Zoom plugin for Claude.